# Decision guide: keep the session or create a new one in the `openshell/` demo

The `openshell/` demo of anthropics/claude-quickstarts pairs each Managed Agents session with an NVIDIA OpenShell sandbox, which the host script `on-work.sh` manages under the rules in `policy.yaml`. After a failure, the question is whether the same session can continue.

**Does `ant beta:sessions:events send` answer a `user.message` with 400 `waiting on responses to events [...]`?** Create a new session. The script exited non-zero on this session's work item, which left the agent's tool call without a response, and nothing retries it. Correct whatever `on-work.sh` logged first.

**Did the script log `is in Error and cannot be stopped: deleting it, /workspace included`, or `is in Error, deleting it` on the next work item?** OpenShell cannot start or stop a sandbox in `Error`, so deletion is the script's response. What comes next depends on the cause:

- If the main process, `sleep infinity`, died (most likely because the agent, running as the same user, killed it), keep the session. Its next message receives a new sandbox whose `/workspace` is empty.
- If `sandbox create` failed after the gateway had accepted it, for instance on an image that cannot be pulled, the session is stuck. Repair the image and start a new session.

**Are you changing the image?** Leave the workload non-root. An image declaring `USER root` is rejected with `IdentityResolutionFailed: descriptor error: workload identity must not contain UID or GID zero`. The demo's `USER sandbox` works, and a substitute non-root user must own `/workspace` because OpenShell does not chown it.

**Does bash fail with `open /dev/ptmx: permission denied` while read, write and grep succeed?** The worker needs a pseudo-terminal for bash, so restore `/dev/ptmx` and `/dev/pts` to `read_write` in `policy.yaml`. Verify with a new session, because a sandbox's file rules are locked in once it has started.